**What is SharedArrayBuffer, and why does a Zoom web reference talk about it?**

SharedArrayBuffer, often shortened to SAB, is a web API that enables shared memory in JavaScript. It significantly improves performance for features built on WebAssembly, and Zoom uses it to power advanced features. For that reason the partner-built Zoom plugin in Anthropic's knowledge-work-plugins GitHub repository includes a reference page on SharedArrayBuffer among its Meeting SDK Web material. The plugin is a Claude plugin for planning, building and debugging Zoom integrations, and the page is stored at `partner-built/zoom-plugin/skills/meeting-sdk/web/concepts/sharedarraybuffer.md`.